An online tutoring marketplace has a job that waits for an "expired" event before it nudges someone to look at a security sign-off again. A deadline passed last week and no nudge went out.

The job reads `org_security_control_attestation_updated` activities from the Activity Feed of Claude Platform's Compliance API, which log changes to attestations on the Security posture page. Not every end date that arrives gets an activity, so waiting for one is unreliable. The end date itself is in `review_date`: an ISO 8601 date for the UTC day on which the attestation is due to end. It is absent when the attestation was cleared or saved with no end date. The job can store it and compare it with today's UTC date in Python:

```python
from datetime import date, datetime, timezone

review = activity.get("review_date")
today = datetime.now(timezone.utc).date()
due = review is not None and date.fromisoformat(review) <= today
```